**Q: I assume the RT (Request Tracker) plugin for Claude is read-only, so it finds tickets but never changes them. Correct?**

No, it writes as well as reads. The RT (Request Tracker) plugin in the Claude marketplace connects Claude to a live RT instance, and its listing names these capabilities:

- searching tickets with TicketSQL, the query language used for ticket searches
- reading ticket details and history
- creating and updating tickets
- adding comments and replies
- looking up queues and users

Two of those five items, creating and updating tickets and adding comments and replies, change what is stored in RT. The other three cover searching, reading and lookup.